**We ship one product to customers on AWS, Google Cloud and Microsoft, and I don't want per-cloud branches in the code that dials Claude's token spend up or down. Are any models safe to pick everywhere?**

Six models support the effort parameter (`output_config.effort`) through the Messages API on every listed cloud platform: Claude Opus 5.5, Claude Opus 5, Claude Opus 4.8, Claude Sonnet 5.5, Claude Sonnet 5 and Claude Haiku 5.5.

"Every platform" here means Amazon Bedrock, Amazon Bedrock (bedrock-runtime), Claude Platform on AWS, Claude Models on Google Cloud in both its Anthropic managed and Google managed forms, and Microsoft Foundry hosted on either Anthropic or Azure. The overlap applies to the Messages API only. Managed Agents effort is listed on fewer platforms, so check it separately if you run agents.